After working through "Being the human in the loop," the fifth lesson of AI Fluency for Students on Claude Academy, a learner has one more step for earning recognition of the course material. The next lesson holds the final quiz. Taking that quiz is how the learner earns the course's completion badge.